`quote_unavailable: <reason>` is the entry that a cell's `notes` must contain, under the tabular-review skill of Anthropic's corporate-legal plugin (claude-for-legal repository), when a sub-agent cannot locate and copy the exact text. Listed causes are a truncated document, OCR garbage, a provision implied but not written, and a section heading visible while its body is not loaded. In that case the state is `needs_review` and `value` is null. The skill says it is never acceptable to set `state: answered` with a composed or reconstructed quote.